Structural protection of ground truth means arranging a Claude Platform eval so that the model under test has no path at all to the expected answers. The answers are kept out of its sandbox files, its repos and anything else it can read. Wording in a prompt cannot substitute for this arrangement: telling the model "don't look" is not a defence.